`items.period` and `items.currency` give context to each row of `anthropic_beta_effective_spend_limits`, a data source in the public beta Anthropic Terraform provider. `period` is the period that the row's effective limit and spend are reported for, and its available values are "daily", "monthly" and "weekly". `currency` is the ISO 4217 code of the organization's billing currency, and it is the unit for both `amount` and `period_to_date_spend`.

```hcl
data "anthropic_beta_effective_spend_limits" "all" {}

output "weekly_rows" {
  value = [for row in data.anthropic_beta_effective_spend_limits.all.items : row if row.period == "weekly"]
}
```